An internal onboarding note at Lukas's agency tells new hires to add `[1m]` to the Opus 4.7 model ID when using Claude Code on Amazon Bedrock. A newer colleague says she never did that and still has the large window. Lukas, who maintains the note, wants to know who is right.

Both are, for different Claude Code versions. Before v2.1.287, the Fable models and Opus 4.7 and later ran with a 200K token context window by default on the Amazon Bedrock Invoke API, and they reached the 1M window there through a `[1m]` suffix. From v2.1.287, those models run with 1M by default and need no suffix.

Lukas updates the note to name the version. He keeps the suffix advice for Opus 4.6 and Sonnet 4.6, which still reach 1M on the Invoke API through their `[1m]` variant.